**Recognizing streaming methods in the Anthropic C# SDK**

*How can I tell which SDK methods stream, and what type do they hand back? I assumed the "Streaming" name only shows up where there's a regular twin to distinguish it from.*

The name is the reliable signal, and it doesn't depend on a twin. Every streaming method in the Anthropic C# SDK ends in `Streaming`, including those with no non-streaming variant.

These methods return an `IAsyncEnumerable`, the .NET type for asynchronous sequences. Its items are response chunks, and you can process each one the moment it arrives without waiting for the complete response. On the wire, streaming methods generally correspond to SSE (server-sent events) or JSONL responses. `client.Messages.CreateStreaming` is an example of the naming pattern.